# How to watch for sensitive data in Claude Enterprise

For Claude Enterprise, the Claude Compliance API exposes conversation content such as chats, uploaded files and projects, which data security platforms can inspect. These steps connect one.

1. **Enable the API.** Only the organization's Primary Owner can turn on the Compliance API, from Organization settings > API.

2. **Create an access key.** On the same page, click "+Create key" under Keys. The Primary Owner can make a key covering every linked organization, while Owners can make keys limited to their own organization.

3. **Pick a platform by the way it inspects data.**
   - Forcepoint pulls every conversation, file upload, piece of generated content and user activity into a unified AI governance dashboard. Teams apply their existing DLP (data loss prevention) and DSPM (data security posture management) policies across all Claude interactions.
   - Fortinet's data security posture management integration analyzes user interactions, including prompts and uploaded files, for potential exposure of PII, PHI, CHD (personal, health and cardholder data) and authentication data. It adds visibility, alerting and auditability.
   - Eon governs Claude use with automated data classification and natural-language security queries, giving visibility and control over sensitive data shared with AI tools.
   - Harmonic Security classifies every interaction with proprietary detection models across Desktop, Web, Mobile, Claude Code and Cowork. It surfaces sensitive-data exposure, prompt injection, and usage and adoption insights by team, department and location.

4. **Connect the instance** to the chosen platform, using the vendor's setup guide where it publishes one.

5. **Check for earlier activity.** With Forcepoint, historical activity is backfilled the moment the connector is deployed, so the dashboard includes interactions that predate the connection.